**Filing a support ticket about one bad Claude API response out of thousands. How do I point to that exact call?**

Give support the value of the `request-id` header from that response. The Claude API includes this header in its responses, and it holds a globally unique identifier for the request, so it singles out one call among all the others. The value looks like this:

```
request-id: req_018EeWyXxfu5pfWkrYcMdjWG
```

It arrives as an HTTP response header, so that is where your code needs to read it. Recording it as responses come in means that you'll have it available whenever you contact support about a specific request.